AI Fluency for Scientists (beta), a Claude Academy course for life scientists, lists three abilities that learners have by the end. They can get help analyzing sensitive data without sharing the data. They can ask for answers that they are able to check, with the code, assumptions and sources shown. They can also hand off a whole workflow and test whether the result can be trusted.